**Q: I'm new to Anthropic's Small Business plugin. How is Claude supposed to make a review reply sound like me and not like a generic company?**

The plugin's review-reputation skill, which drafts responses to customer reviews, tells Claude to read the voice profile file, `shared/voice-profile.md`, before it drafts anything. The skill's response-patterns reference points to it by the relative path `../../../shared/voice-profile.md`. The reasoning is that these replies go out under the owner's name, in public, and permanently. In the reference's words, "A guessed voice is worse here than anywhere else in the plugin." Claude is therefore meant to work from that file instead of guessing how you write.